**I heard that the Orla connector shows Claude fraud findings for any Orla space, personal ones included. Is that right?**

No, that read access comes with a condition. Through the Orla connector, Claude can read open fraud findings on the people you pay, but only for business spaces with counterparty monitoring. A counterparty here is someone you pay, so both parts have to hold: the Orla space must be a business one, and it must have that monitoring. Reading a finding is also separate from ruling on it, since fraud verdicts are not offered through Orla's Claude connector.